Exa MCP, as the Exa connector is called in the description on its Claude marketplace listing, has two web capabilities according to that listing. It provides web searches in real time, and it can extract content from any URL. These are the listing's own claims about the connector, and they correspond to the "Web Search" half of its tagline, "Web Search + Code Docs Search."